Before merging a change that tags Claude requests by customer, a reviewer at a company selling a meeting-minutes tool to city councils asks what could go wrong on Amazon Bedrock. The tags are IDs of user profiles, the end-customer records created in a Claude API organization or one on Claude Platform on AWS, since Bedrock has no profile endpoints.

Three conditions apply. First, the AWS account must be linked to the organization holding the profiles before any ID is sent. Second, only certain Bedrock models and endpoints take the ID, and elsewhere it can return a 400. On Bedrock it travels as a top-level `user_profile_id` body field instead of the `anthropic-user-profile-id` header. Third, a successful response is no confirmation that the ID matches a profile.

The reviewer asks the author to confirm the link, the model and endpoint, and where each council's stored ID comes from.